**Invalid `sshConfigs` entries: two different outcomes**

An `sshConfigs` entry defines one ready-made SSH connection for Claude Desktop, and a faulty entry is handled according to where the key is set. In the Claude Desktop configuration, an entry with a missing or invalid field, such as `sshPort` in quotes, is ignored and the remaining entries are kept. In Claude Code's managed settings, a single invalid entry causes Claude Code to discard the entire `sshConfigs` key from that file or policy, and the app displays no message. Other keys there, `disableDesktopLocalSessions` included, continue to apply.